# Briefing: The Video SDK Android 5-Minute Preflight Runbook

The Zoom plugin is a partner-built Claude plugin for planning, building and debugging Zoom integrations, kept in Anthropic's `anthropics/knowledge-work-plugins` GitHub repository. Among its files is the Video SDK Android 5-Minute Preflight Runbook, found at `partner-built/zoom-plugin/skills/video-sdk/android/RUNBOOK.md`. Its opening instruction is "Use this before deep debugging," and it applies to Android apps built on Zoom's Video SDK.

**Status of the file.** The runbook describes itself as an operational convention that is recommended. It is not a required skill file, and the skill's entrypoint is `SKILL.md`.

**Order of work.** Five confirmations come first: integration surface, required credentials, lifecycle order, event/state handling, and cleanup plus upgrade posture. After those, the developer runs a set of quick probes and then consults a fast decision tree that links symptoms to likely causes.

**The opening check.** "Integration surface" means which Zoom product the app is built on. The runbook asks the developer to confirm that the app is a Video SDK custom session flow for Android and not Meeting SDK. It also asks for verification that session events, not meeting semantics, drive the UI and state. An app on a wrapper platform needs one more thing: synchronization checks on the bridge between JS and native code.

**A caution about names.** SDK and API names can drift from one version to another, the runbook warns, so current names should be validated against the docs or raw docs before release. It lists two official locations:

- https://developers.zoom.us/docs/video-sdk/android/
- https://marketplacefront.zoom.us/sdk/custom/android/index.html